# Worked Example: Retrieving an Earlier File with the Claude Code Discord Plugin

Suppose a paired user asks the bot to look at a file posted a little earlier in a channel and send back a revised copy. The plugin's tools handle the request in three stages.

**1. Find the message.** Bots have no access to Discord's search API, so the assistant's only lookback is `fetch_messages`. The tool returns recent history from the channel, ordered oldest first and limited to 100 messages per call. Every line includes its message ID, and a message carrying attachments is marked `+Natt`. That marker and ID identify the post holding the file.

**2. Download the file.** The plugin does not download attachments automatically. For an incoming message, the `<channel>` notification lists each attachment's name, type and size, and the assistant requests the file when it actually wants it. Historical messages found through `fetch_messages` follow the same path:

```
download_attachment(chat_id, message_id)
```

All attachments of that message are saved to `~/.claude/channels/discord/inbox/`, and the tool returns their file paths and metadata.

**3. Send the answer.** The assistant calls `reply` with `chat_id` and `text`. Setting `reply_to` to the ID of the earlier message gives native threading, and `files` carries the absolute path of the revised copy. One call can attach up to 10 files of 25MB each. The text is auto-chunked, files go with the first chunk, and the tool returns the sent message ID or IDs.